Timing separates the ways a dynamic workflow, an agent-started job in Claude Managed Agents (beta), can be rejected. If the server turns it down at the start, a `workflow_run.error` arrives and no run ever exists. If the trouble shows up later, a `workflow_run.error` comes first and the run then ends with a `result.error.type` naming the kind of problem. Exceeding one of the server's limits that have no listed number produces `"unknown_error"`. Violating a workflow rule that isn't a limit produces `"program_error"`.